At which hop does a tool call become readable? A developer on a planetarium's show-programming assistant wants to know before she spends time looking for request contents at the wrong container.

With MCP tunnels on Claude Platform (research preview, access by request), the answer follows from **inner TLS**. This is a second TLS handshake carried inside the tunnel's plaintext WebSocket stream, between Anthropic's back end and the proxy, Anthropic's routing component in her network. The proxy presents a server certificate signed by a CA registered on the tunnel. Only the planetarium holds the private key, so the transport provider cannot read requests or responses.

The tunnel edge on Cloudflare's network and the cloudflared connector sit in between and see only ciphertext. Inner TLS terminates at the proxy, the first place inside her network where MCP (Model Context Protocol) request payloads are readable.